A data engineer installed a plugin that keeps a coding session from ending, and she worries it will also trap her ordinary sessions when she has started no repeated task.

The plugin is ralph-loop for Claude Code. Its hook script, `hooks/stop-hook.sh`, runs as a Stop hook, prevents session exit and keeps the loop going. It does so only while a loop is active, and the sign of an active loop is the state file `.claude/ralph-loop.local.md`. The script checks for that file before doing anything else:

```bash
RALPH_STATE_FILE=".claude/ralph-loop.local.md"

# Quick exit if no active loop
if [[ ! -f "$RALPH_STATE_FILE" ]]; then
  exit 0
fi
```

When the file is missing, the script exits with status 0 immediately and the session is allowed to stop. Her normal sessions, which have no state file, end as usual.